**Letting a teammate watch deployments without changing them**

A team lead may want a colleague to see deployments on Claude Models on Google Cloud (Anthropic managed) while being unable to create, edit, archive, run, pause or unpause them. The predefined role `roles/claude.viewer` matches that need. Of the eight deployment permissions it carries only `deployments.get` and `deployments.list`. Those six actions map to `deployments.create`, `deployments.update`, `deployments.archive`, `deployments.run`, `deployments.pause` and `deployments.unpause`, which the colleague would gain only with the User or Admin role among the predefined three.